After application code has executed a file operation that Claude requested, using the application's own storage, the outcome has to go back to Claude tied to the right request. The link is an identifier: when Claude's `tool_use` block has `"id": "toolu_01D5E6F7G8H9I0J1K2L3M4N5"`, the reply is a `tool_result` block with `"tool_use_id": "toolu_01D5E6F7G8H9I0J1K2L3M4N5"` and the output in `content`. Every operation of the Claude API's client-side memory tool, available on Claude 4 and later models, is returned this way.